# Checklist: can the Claude API reach your OpenTelemetry collector?

Run through these checks before registering a telemetry destination, the beta Claude API object that names the collector receiving an organization's spans. The first two concern what the URL may contain, and the rest concern what happens at delivery.

1. **Scheme, host and port.** `endpoint_url` uses `https` with a hostname such as `gateway.example.com`. An IP address is not allowed, and any explicit port is 443.
2. **Nothing extra in the URL.** It has no query string, no fragment, and no username and password, and it is at most 2,048 characters long.
3. **The hostname resolves.** A DNS answer saying that the name doesn't exist, or that it has no address, makes the address invalid.
4. **The address is public.** A hostname that points to a loopback, link-local, private-network or cloud-metadata address, or to any other reserved or non-routable one, is invalid too. The API won't connect to it, and it retries a bounded number of times, as it does after a timeout.
5. **The endpoint answers directly.** One 3xx response is enough for the API to disable the destination with reason `redirect`, because it never follows redirects.

Other failures take longer to disable a destination. When deliveries fail with no success in between for longer than a threshold that Anthropic configures, the destination is disabled with reason `sustained_failure`. The threshold is outside the API contract. If the most recent failed delivery was an invalid address, the reason reads `invalid_address` instead. A timeout or server failure in the DNS lookup is a temporary DNS failure and doesn't count as an invalid address.